Adding, editing or removing a telemetry destination for an Anthropic organization can't be done with an API key. The same holds for managing service accounts and for the federation issuers and federation rules of workload identity federation (WIF): those Admin API endpoints reject keys outright. All of this work calls for an `org:admin` OAuth token. Supply it to the Anthropic SDK or `ant` CLI through `ANTHROPIC_AUTH_TOKEN`, and keep `ANTHROPIC_API_KEY` unset, because the key is chosen when both variables exist.